**Local services that could act for a runner's user**

Sessions on a self-hosted Claude Code runner run as the runner's user. In a self-hosted Agent Proxy setup (public beta), the host must offer that user no local service or reachable Unix socket that forwards traffic or runs actions on its behalf. Stop or move any service that does. To find them on a VM, look outside `/run` and `/tmp` for socket files writable by the user. Listening sockets with a name but no file won't turn up in that search, so read `/proc/net/unix` as well.